Console downloading of Message Batch results is a capability that can be switched off. The Message Batches API processes Messages requests asynchronously and produces results for later retrieval, and downloading those results in the Console can be disabled at the organization level, covering everything, or on a per-workspace basis, covering only the workspaces chosen.